Content modes and token counting rules are two features of OpenTelemetry tracing on Claude Platform, and the content modes have limits. Both topics are treated in the overview at `https://platform.claude.com/docs/en/manage-claude/opentelemetry.md`. The overview also shows example traces and explains what SDK tracing covers compared with API tracing, the platform's two kinds of tracing.